**Why to update the SDK before enabling auto mode for custom tools**

A custom tool call that the server has denied can still be run if the developer's app relies on an older SDK tool runner or environment worker. For this reason, Anthropic's December 9, 2026 changelog entry says to update before turning on auto mode, the beta `auto` permission policy for custom tools in Claude Managed Agents. In the latest SDKs, those components read the server's verdict automatically from `evaluated_permission` on each `agent.custom_tool_use` event.